**Console or Admin API: two routes to the same Google Cloud Storage bucket**

Enterprise Frontier Safeguards (EFS), a beta, offers customer-owned storage, which holds a workspace's Sealed Safety Data in your own bucket. On Google Cloud Storage you can set it up in the Claude Console or with the Claude Admin API.

| Route | Sequence |
| --- | --- |
| Claude Console | Download a Terraform file, apply it, test the result |
| Admin API | Register the bucket, download the Terraform file from the Console, apply it, activate the bucket |

Neither route skips the Console, since the Terraform file comes from there. On the Console route, the **Connect storage** dialog has you select **Terraform**, enter the project's ID, and save `customer-bucket-setup-gcs.tf` in an empty folder. You run the commands in that folder, and the dialog displays the two `terraform` commands with your values filled in.

Applying the file produces the bucket, an `HSM` Cloud KMS key that encrypts it, custom roles, and grants to Anthropic's accounts. It also readies the bucket for Transcripts and Safety Cases.

On the API route, registration in Python creates an External Storage, Anthropic's record of the bucket, and creates nothing in Google Cloud:

```python
client = anthropic.Anthropic()

storage = client.beta.organization.external_storage.create(
    display_name="Claude retention",
    provider_config={
        "type": "gcp",
        "project_number": "123456789012",
        "bucket_name": "acme-claude-retention",
        "region": "us-east5",
    },
)
```

A refused call fails with an error whose text carries the full response body, and `error.details.error_code` in that body tells you why. The Rust SDK differs: its error text omits the body, so Rust code calls `error_code()` on the API error.